**Making a hook behave differently per user, project or environment**

User-specific rules, project-specific validation and a split between CI and local development can all be handled by testing the environment at the top of a Claude Code hook script. To spare a trusted user the detailed checks, the script leaves early for `admin`:

```bash
#!/bin/bash
# Skip detailed checks for admin users
if [ "$USER" = "admin" ]; then
  exit 0
fi

# Full validation for other users
input=$(cat)
# ... validation code ...
```

For CI-only validation, an empty `$CI` leads the script to output `{"continue": true}` and exit 0. The plugin-dev toolkit's "Advanced Hook Use Cases" reference names this technique conditional hook execution.